**Why would a reviewer model help on some Claude API tasks and not on others?**

Look at whether the task leaves something to check. Verification transfers between models, while capability does not. A second model can examine a visible, checkable artifact, but pairing two models does not hand one model's capability to the other. For that reason, a task with such an artifact is a documented exception in an eval-driven cost-reduction search: it makes a multi-model topology, meaning a team of models, worth a task-shape preflight. Worth a preflight does not mean worth adopting. Multi-model designs remain the last lever in the search order, and the candidate must still beat the model×effort frontier, which is what one model delivers as you vary its effort level.